The default tier profiles in Anthropic's `k12-lesson-differentiation` skill describe what Claude is to assume about social studies students when no formative assessment (FA) data is available. Below: content vocabulary gaps are likely and a sourcing routine is not yet internalized, so the scaffold is a guided annotation frame plus a word bank. At: core vocabulary is mostly in place, and students apply sourcing and contextualization with prompting. Above: students handle grade-level text independently, apply sourcing and contextualization with some independence, and are ready for corroboration or multi-source tasks.